A Slack alert at a used-bookstore recommendation service is wired to announce "writes finished" when a bucket's status flips. The developer built it to know when the team's old Google Cloud bucket has gone idle.

The alert watches the wrong signal. For customer-owned storage in Enterprise Frontier Safeguards (EFS, in beta), which keeps Sealed Safety Data in your own bucket, the status becomes `draining` after the last workspace detaches through the Admin API. The Claude Console displays it as **Draining**. It means that no workspace uses the bucket now but at least one did before. It can appear early and has no end date, so it doesn't prove that writes have stopped.

Use the bucket's contents as evidence. Send test requests with no sensitive data from each workspace, and list the bucket's `safeguards-data/slab/` folder until no new objects arrive. Keep the bucket and Anthropic's access to it in the meantime.